Anthropic's Verification Portal adjusts its vendor-link application (for zero data retention or Enterprise Frontier Safeguards, in beta, on Claude requests) by organization type:

- A public body adds a government web page that names it, and can skip the finance figure, majority owner and registration details.
- A private university adds an accreditation ID, and can skip the registration number.
- A public university adds both items, and can skip the finance figure, majority owner and registration number.

A separate legal entity, or a government-owned or controlled lab, enterprise or fund, still gives its registration details.